**What coordinate space does Claude use for points?**

*Asking Claude Opus 5.6 for a button's location via the Claude API. Percentages? Pixels of my file?*

Absolute pixels, measured on the image as Claude processes it, after any resizing. When your file exceeds the model's resolution limits, that differs from your original. Claude Opus 5.6 is on the high-resolution tier, where a 3840x2160 px image is downsized to 2576x1449 px, so points and bounding boxes refer to the smaller version.

There are two ways to align them: resize the image yourself before sending it, or rescale the returned coordinates to the original's dimensions. Either way, treat Claude's coordinate and localization output as approximate, and verify it before your application depends on it.